**Q:** I already maintain permission rules in my Claude Code settings files. Do any of them carry over to shell commands that run in the Bash sandbox?

**A:** Claude Code can apply three kinds of permission rules from your settings files to sandboxed commands, the shell commands whose file writes and network hosts your operating system limits:

* **Domains:** `WebFetch(domain:host)` allow and deny rules
* **Write paths:** `Edit(path)` allow and deny rules
* **Read paths:** `Read(path)` deny rules

For domains and write paths, both allow and deny rules can apply, while for read paths it is the deny rules. You may also have domain rules that you never typed, because choosing **Yes, and don't ask again** on a network prompt adds a `WebFetch(domain:host)` allow rule.